Two teams can pull the same cost lever on the Claude Platform and see different results, because transcript length, how neatly tasks divide into parts, and how often work gets escalated all affect the outcome. New models and new prices move results over time too. For these reasons a developer should run measurements on their own tasks and treat Anthropic's published cost and quality numbers as tied to the list prices in effect when they were taken.